An agent for a knitting-pattern shop rescales patterns to new sizes. The arithmetic uses only the pattern itself, so the developer sees no reason for it to search or fetch pages, and she wants a chance to approve calls that pause.

The agent toolset in Managed Agents (beta) covers both wishes. `DefaultConfig` sets the `auto` permission policy, under which a call can pause for approval, and `Configs` switches off the web fetch and web search tools. In C#:

```csharp
using Anthropic.Models.Beta.Agents;

var toolset = new BetaManagedAgentsAgentToolset20260401Params
{
    DefaultConfig = new() { PermissionPolicy = new BetaManagedAgentsAutoPolicy() },
    Configs =
    [
        new BetaManagedAgentsWebFetchToolConfigParams { Enabled = false },
        new BetaManagedAgentsWebSearchToolConfigParams { Enabled = false },
    ],
};
```

The toolset is passed as `Tools = [toolset]` to `client.Beta.Agents.Create`. The two web tools should be turned on only for a job that needs the web.